# How to move a Docker Compose install of self-hosted Claude Managed Agents to Amazon Bedrock

These steps redirect a self-hosted Claude Managed Agents server's model calls from the Claude API to Amazon Bedrock.

**1. Edit the server's settings file.**

```yaml
inference:
  provider: bedrock
  region: us-east-1
```

**2. Supply an AWS credential.** The server signs each call with whatever the AWS SDK's default credential chain finds on the host. On a workstation, that can be `AWS_PROFILE` or `AWS_ACCESS_KEY_ID`; elsewhere it can be a task role or a pod identity. Under Docker Compose, pass each variable and file that the credential uses to the server. Kubernetes installs differ: the server chart passes no AWS, Google Cloud, or Azure variables, so they rely on the cloud's workload identity.

**3. Prepare the AWS account.** Enable the models that your agents use, then grant the signing identity:

- `bedrock:InvokeModel` and `bedrock:InvokeModelWithResponseStream` on those models and on the inference profiles that you use.
- `bedrock:ListFoundationModels` and `bedrock:ListInferenceProfiles` on resource `*`. The server reads Bedrock's model lists so that agents can use a model newer than the server's release. Setting `inference.list_models` to `false` skips that step.

**4. Apply the change.** Normally you restart your servers. If step 2 touched `.env` or `docker-compose.yml`, a restart is not enough because it doesn't reread either file. Run this instead:

```bash
docker compose up -d
```

**5. Check the provider** once the servers are running again.